The policy-monitor skill in the privacy-legal plugin (Anthropic's claude-for-legal repository) has a specific check for a GLBA / Reg P footprint, meaning a financial institution that handles NPI (nonpublic personal information). It diffs practice against the GLBA initial and annual privacy notice under 12 C.F.R. Part 1016, or the functional regulator's equivalent. The skill flags three kinds of change that the Reg P notice fails to reflect: new NPI categories, sharing with non-affiliated third parties, and altered opt-out mechanics. A data processing agreement (DPA) signed with an analytics vendor receiving NPI counts as a gap when no matching Reg P notice update exists.